A clinical research fellow drafting her first device protocol has finished answering the setup questions. She wants to be sure that setup worked and to know what comes next.

The clinical-trial-protocol skill in Anthropic's anthropics/healthcare GitHub repository ends its initialization step by telling Claude to display this confirmation:

```
✓ Intervention metadata initialized: [Intervention Name]
✓ Intervention Type: [Device/Drug]
✓ Metadata saved to: waypoints/intervention_metadata.json

Ready to begin clinical protocol development.

Next Steps:
  1. Run Step 1: Research Similar Protocols
  2. Or run the full orchestrated workflow (main clinical-trial-protocol)

To proceed with protocol development, invoke the full orchestrator.
```

The three checked lines let her verify the intervention name, confirm that the type reads Device, and see the path where the metadata was saved. The message then gives her two ways forward. She can run Step 1, Research Similar Protocols, or she can run the full orchestrated workflow of the main clinical-trial-protocol skill.